**Q: I've turned on a bunch of plugins and skills for my claude.ai account and lost track. Can Claude Code tell me what's enabled?**

Yes, in the right kind of session. Claude Code has two built-in tools for this: `ListPlugins` lists the plugins enabled for your claude.ai account, and `ListSkills` lists the skills enabled for your claude.ai account. They are available in the same sessions. Both require a cloud session or the desktop app, and neither is available on third-party providers. If Claude lacks these tools, check whether you are in a cloud session or the desktop app, and whether you are running through a third-party provider.